**`action={"type": "block"}` in a Python update of a Claude Tag domain entry**

`action={"type": "block"}` converts an allow entry in a Claude Tag Bundle into a block entry. Paired with `None` for `ports`, `methods`, and `path_patterns`, it blocks every request to the entry's hosts. The entry ID, which starts with `apr_`, is the first argument, and the Bundle's ID goes in `bundle_id`. The Claude Tag API is in beta for Claude Enterprise organizations only.

```python
client = anthropic.Anthropic()

domain = client.beta.organization.claude_tag.bundles.domains.update(
    "apr_01Tk7mWb4XcQ9dF2yLs8Vn3e",
    bundle_id="capp_011CZkZjLP1cWxj5EtMmdgbq",
    match={"ports": None, "methods": None, "path_patterns": None},
    action={"type": "block"},
)

print(domain.action.type)
```

The last line prints the entry's new action.